# Lab exercise: predict, run and modify a low-effort Claude Haiku 5.5 request (Python)

This exercise uses the Anthropic Python SDK and the Messages API. Replace `[feedback text]` with a customer comment of your own before running it.

```python
import anthropic

client = anthropic.Anthropic()

message = client.messages.create(
    model="claude-haiku-5-5",
    max_tokens=1024,
    output_config={"effort": "low"},
    messages=[
        {
            "role": "user",
            "content": "Summarize this customer feedback in 2 sentences: [feedback text]",
        }
    ],
)
print(next(block.text for block in message.content if block.type == "text"))
```

**Task 1.** Find the two arguments that make this call suitable for time-sensitive work.
*Answer:* `model` selects Claude Haiku 5.5, which offers the fastest response times while keeping high intelligence. `output_config` carries the effort setting, that model's main dial for speed and cost, and `low` is its cheapest and fastest level.

**Task 2.** The prompt requests two sentences. Explain why `max_tokens` is 1024 and not something tiny.
*Answer:* The value leaves room for thinking. Brevity here comes from the wording of the prompt, and the token limit is sized for more than the visible summary.

**Task 3.** Describe what the last line prints.
*Answer:* `message.content` holds content blocks, each with a `type`. The generator passes over any block whose type isn't `"text"`, and `next` returns the `text` of the first one that matches.

**Task 4.** A classmate moves `effort` out of `output_config` and passes it as a top-level argument. Restore the line.
*Answer:* `output_config={"effort": "low"}`.